An operations manager at a pension fund is writing an internal guide for analysts who use Chronograph. She wants to list exactly which operations become available once the firm's portfolio data is connected to Claude, using the precise names.

Her answer is on the Claude marketplace listing for the Chronograph MCP server, the connector that lets users interact with their Chronograph data directly in Claude. The listing names seven tools, which are the individual operations that the connector offers:

- `query-help-center-documentation`
- `get-help-center-article`
- `top-exposures`
- `run-query`
- `entity-search`
- `commitment-history`
- `investment-metrics`

Two of the seven names refer to the help center, and the other five do not. She copies all seven into her guide as written, in lowercase with hyphens. She also notes the listing's summary: the server allows users to query portfolio data, analyze investments, search for entities, retrieve performance metrics, and access Chronograph's help documentation.